# Event setup and SOLO mode in Agent Battle compared

Agent Battle, the Claude Managed Agents workshop demo in the anthropics/cwc-workshops repository, can be set up against an event server at `EVENT_URL` or in SOLO mode. The choice comes from the `.env.event` file, which supplies `EVENT_URL`, `LEADERBOARD_KEY` and `MC_SEED`. Since `setup.sh` loads that file without help, the `/cwc-setup` Claude Code command instructs Claude not to hold up setup over those three variables.

**With an event URL.** The participant's Minecraft bot connects outbound to the event server, and the cloud agent reaches the bot through that connection, so no tunnels are created. When setup reports `bot did not register with the relay`, the command's playbook sends Claude to `/tmp/mc-bot.log` to look for `[relay]` lines, and has it test the server from the participant's machine:

```bash
curl $EVENT_URL/api/config
```

If the event server is fine but WebSockets cannot connect, the venue network may be blocking them, and the playbook says to escalate to the facilitator.

**With an empty `EVENT_URL`.** Setup runs in SOLO mode, which starts a local event server and one quick-tunnel. The command calls this correct for at-home practice. Two playbook entries belong to this mode:

- `event server failed` is explained in `/tmp/event-local.log`. The usual cause is a missing `(cd event && npm install)`.
- `tunnel failed` occurs only in SOLO mode and is described as a transient issue with cloudflared, the program that `tunnel.sh` downloads. Running `./setup.sh` again is the remedy. If `/tmp/cloudflared` is missing or zero-byte, it is to be deleted so that `tunnel.sh` re-downloads it.